**Running code in the agent loop without relying on Claude to call it**

Some logic should run at a set point of the agent loop rather than when the model chooses to invoke it, for example a check on a Bash command before it executes. For deterministic processing of this kind, and for automated feedback to Claude, the Claude Agent SDK for Python lets you write a Python function that the Claude Code application itself invokes. Claude the model does not make that call. Such a function is called a hook, and you use it with `ClaudeSDKClient`, which enables hooks where `query()` does not.